Amazon Bedrock's version of Claude Managed Agents memory stores, which is in beta, connects the agent to its store through memory tools. The service runs those tools. The store is not presented as a directory mounted in the agent's sandbox. A memory store is where an agent keeps information that should survive across sessions, such as user preferences or prior mistakes. Setup instructions for this arrangement come from AWS's documentation, and memory store requests on Amazon Bedrock use the `managed-agents-2026-04-01` beta header.